The citations checklist in the earnings-analysis skill's best-practices.md, part of Anthropic's earnings-reviewer plugin (anthropics/financial-services), is marked MANDATORY. In an earnings update, every number needs a source. Each figure cites a specific document name and date, each table cites a document, and page or slide numbers are included where applicable. Quotes from management cite the speaker's name and the document in which the statement appears.